**Two ways to install alert rules in oncall-kit, compared**

During Phase 2 (Interview), the oncall-setup skill in Anthropic's oncall-kit repository has the team choose how Claude's alert-rule proposals get installed. Proposals come in a paste-ready native form, such as monitor JSON, Terraform, PromQL or UI steps, that a human can install in under a minute; prose proposals are not acceptable.

| | Default | Alert-editor extension |
|---|---|---|
| How chosen | Applies unless the team opts in | Opt-in only |
| Who installs | A human | Claude |
| Credential | No write credentials to monitored systems | Separate, additive-only write credential to the alerting tool |
| Permission | The paste is the permission | Explicit per-rule approval in the channel |
| Existing rules | The kit stays fully read-only | Never modified, deleted or silenced |
| Record | No Claude writes to log | Every write logged to `lessons.md`; opt-in recorded in `ONCALL.md` and `STACK.md`'s access posture |

The skill has Claude present the trade honestly: the extension saves a paste, while the default keeps "no write credentials to monitored systems" true without asterisks.

The choice sits beside the read-only guarantee, which Claude states once to the team. The on-call agent never changes the state of any monitored system, and it produces only messages, log entries, proposed PRs and pages. No allowlist exists to configure. Automated mitigation is outside the kit's scope, and a team that wants it should design it separately, on an accountable human identity.

The lifecycle windows follow the same line. The skill suggests 24 hours of quiet before an open incident gets a "looks stale" nudge and 72 hours before it joins the handoff's zombie list. Humans set the final numbers, and the windows gate what Claude says, never what it changes.